A film production company already has a location-scouting agent that hands permit research to its own helpers. The producer's assistant agent should now call on that scout, helpers and all, but saving the change returns a validation error.

Claude Managed Agents, a beta feature, allows one level of delegation in a multiagent session. The coordinator, meaning the lead agent the session references, is the only agent that delegates. Its roster, the set of agents it may delegate to, cannot include an agent that has `multiagent` set in its own configuration. The create or update fails no matter which `multiagent` type the scout uses, and disabling the scout's workflows does not get it accepted.

The company can flatten the design. It rosters a scouting agent with no `multiagent` setting and places the permit researcher beside it on the assistant's roster, so the assistant directs both.